**MCP prompts: quality control and consistency**

Prompts defined on a Model Context Protocol (MCP) server are pre-written instruction templates, and two of their key benefits are quality control and consistency. Quality control comes from the fact that server authors can test and refine a prompt before users see it. Consistency comes from everyone getting the same high-quality prompt instead of improvising.